**I remember the technical-analyst subagent in "Skills explained" having web search so it could look at competitors. Is that correct?**

It isn't. In Anthropic's March 5, 2026 guide, Web-search belongs to the sample `market-researcher` subagent, while `technical-analyst` has Read, Bash and Grep. Subagents are self-contained agents with their own context and tool permissions, configured in the example in Claude Code or the SDK only. This one is meant for technical competitive analysis:

```
name: technical-analyst
description: Analyze technical architecture, implementation approaches, and engineering decisions. Use for technical competitive analysis.
tools: Read, Bash, Grep
```

Its prompt tells it to review public repositories and technical documentation, assess architecture patterns and technology stack, evaluate scalability and performance approaches, and identify technical strengths and limitations. It ends by asking for actionable technical insights that inform product decisions.